A data engineer pasted a very long log into Claude Code, on top of an afternoon of conversation, and expected the small token number beside the spinner to jump. It barely moved, and he suspected a bug.

Claude Code is behaving as designed. The spinner's token count tracks only what the current turn generates: the text and tool calls that Claude streams back, Claude's thinking, and the output of subagents that run in the foreground. Whatever Claude Code sends to the model is excluded. His pasted log is part of his prompt, so it adds nothing to the count, and neither does the conversation history or the rest of the context. The number climbs as Claude produces output during the turn, so he can use it to follow generated output but not input size.